Teams without paid regulatory subscriptions can still run Anthropic's regulatory monitoring template, because the free, public Federal Register API is its default target, requires no MCP and is workable by itself. Bringing in a paid feed or an agency's own RSS means listing those endpoints in a web_fetch allowlist and updating the scan plan that the orchestrator follows. The allowlist belongs to `feed-reader`, the worker that pulls feeds in Reg Monitor (`reg-monitor`), a Claude Managed Agent cookbook in the claude-for-legal repository.